Thumbs up or thumbs down is the only feedback an HR software team collects on its new employment agreement summaries, which Claude writes. About a third get a thumbs down, and nobody can tell the developer why. She wants a review form that separates one kind of failure from another.

Six success criteria are worth considering when assessing how well Claude performs legal summarization:

- Factual correctness: facts, legal concepts and key points are represented accurately.
- Legal precision: terminology and references to statutes, case law or regulations are correct.
- Conciseness: essential points remain and important details survive.
- Consistency: structure and approach match across documents.
- Readability: the text is clear and easy to understand.
- Bias and fairness: arguments and positions are depicted fairly.

These are suggestions, since summary evaluation can be highly subjective. She replaces the thumbs with one question per criterion.